**`claude.googleapis.com` as the host for Create a Memory**

`claude.googleapis.com` is the host that receives Claude API calls on Google Cloud (Anthropic managed). It serves the beta Create a Memory endpoint, `POST /v1/memory_stores/{memory_store_id}/memories`, which adds a memory to a memory store. A memory is a text document kept at a path inside the store. When the same endpoint is called on the direct Claude API, the request goes to `api.anthropic.com`. On Google Cloud (Anthropic managed), the URL begins with `https://claude.googleapis.com`, and a prefix naming the project, location and workspace comes before the endpoint path.